Mei has never packaged Claude for containers and wants the smallest working starting point before adding her team's Java tools. She is setting up a Claude Code self-hosted environment (public beta on Team and Enterprise plans), whose runners execute cloud sessions inside her network from an image she builds.

This minimal Dockerfile starts from Debian, installs basic packages, downloads the `claude` binary for the version given at build time, sets system-wide git values and makes `claude` the entrypoint:

```dockerfile
FROM debian:bookworm-slim
ARG CLAUDE_CODE_VERSION
RUN apt-get update && apt-get install -y --no-install-recommends git curl ca-certificates openssh-client jq python3 \
 && rm -rf /var/lib/apt/lists/*
RUN curl -fsSL "https://downloads.claude.ai/claude-code-releases/${CLAUDE_CODE_VERSION:?set with --build-arg CLAUDE_CODE_VERSION}/linux-x64/claude" \
      -o /usr/local/bin/claude && chmod +x /usr/local/bin/claude
RUN git config --system user.name "Claude" \
 && git config --system user.email "noreply@anthropic.com" \
 && git config --system --add safe.directory '*'
ENTRYPOINT ["claude"]
```

The `python3` package stays in any image that serves Claude Tag sessions. Mei layers her Java toolchain on top.